**Q: New here. Is an MCP server just a fancier kind of skill? I need Claude Code to work with an outside tool and I'm not sure which to set up.**

No, MCP servers are a different category entirely from skills. In Claude Code, MCP servers provide external tools and integrations, so an MCP server is the feature to look at for your outside tool.

A skill supplies knowledge instead. It holds task-specific expertise, and its instructions join the conversation when Claude matches your request to it. You don't have to choose one for the whole project, because Claude Code's customization features can be used at the same time.